General prompting techniques from prompt engineering improve the quality of Claude's multilingual output. Prompt engineering is the work of writing and refining the instructions sent to Claude, and its general guidance carries over to tasks in languages other than English. It adds to the practices specific to multilingual content: stating the input and output languages explicitly, submitting text in its native script instead of transliteration, and considering cultural context. Claude Platform presents these general techniques in its Prompt engineering overview.